An organization sending only 50 create requests and 200 read requests a minute to Claude Managed Agents is well inside the beta feature's endpoint limits of 300 and 1,200 per minute. That traffic is still subject to two further controls that work at the level of the whole organization. They are the organization's spend limits and its usage-tier rate limits, which apply in addition to the endpoint figures.